After installing a platform extra for the Anthropic Python SDK, where do you import the client from? The answer is always the top-level `anthropic` package, which includes all six platform client classes. The extra's job is to add the dependencies that one client requires. For Claude Models on Google Cloud (Google managed), for example, you install the `vertex` extra and then import `AnthropicVertex` straight from `anthropic`.

```bash
pip install "anthropic[vertex]"
```

```python
from anthropic import AnthropicVertex
```